Greeting cards from an online print shop get a short verse written by Claude. The shop's C# developer has the response in a variable named `message`, and he tries to assign `message.Content` straight to the card's text field as though it were one string.

In the Anthropic C# SDK, `message.Content` holds content blocks, so the verse has to be taken out of the blocks that carry text. Each block has a `TryPickText` method for this purpose:

```csharp
var message = await client.Messages.Create(parameters);

foreach (var block in message.Content)
{
    if (block.TryPickText(out var textBlock))
    {
        Console.WriteLine(textBlock.Text);
    }
}
```

The loop visits every block. When `TryPickText` succeeds, the `out` variable `textBlock` is filled in, and its `Text` property contains the words Claude wrote. For the card, the developer swaps `Console.WriteLine` for the code that places `textBlock.Text` into the layout.